**Product management without founder intervention**

In Anthropic's Founder's Playbook, one exit criterion for the Launch stage, the startup phase that follows the MVP, is that operations run without founder bottlenecks. The playbook ties this to a practical test of dependence. When a founder uses Claude Cowork for a structured audit of operational load, the audit records each recurring task, each decision reaching the founder's desk, and each workflow that occurs only because the founder remembers it. The reasoning is that attention can be freed only after the founder knows exactly where it goes.

Product management processes are treated with the same aim. The playbook says the stage requires lightweight, repeatable processes that need no founder intervention to trigger or function, and it splits the work into two phases.

In the design phase, Claude works out how the product timeline and work cycles will be structured, what a spec needs to include before Claude Code touches a feature, how bug reports get triaged and routed, and what the weekly metrics report covers and how it is distributed. The matching exercise calls the result a product management operating system and names four parts: a defined sprint cadence, a minimum spec template, a bug triage decision tree, and a weekly metrics brief drawing on actual data sources.

The operating phase follows once design is finished. Claude Cowork builds and runs the operational layer, which covers scheduling sprint ceremonies, sending incoming bug reports to the right place, compiling weekly metrics from connected data sources, and keeping user signals flowing into product decisions through a maintained feedback loop. In the exercise, the founder sets up recurring elements such as scheduling, routing and report compilation to happen on schedule without them.